**The comparison between reading the configuration and fetching keys**

Between reading a configuration document and downloading keys, an authorization server has one comparison to make. Take a Claude Managed Agents workload authorization grant (beta; a JWT that Anthropic signs for an agent) whose `iss`, `https://identity.anthropic.com/issuers/iss_abcdefghijklmnopqrstuv`, has already matched a stored customer issuer. The server reads `/.well-known/openid-configuration` under that URL and confirms that the document's `issuer` is that same URL. With that confirmed, it retrieves the signing keys from the address in the document's `jwks_uri` field.